**Q: What does a full answer to an MCP autocomplete call look like on the wire? I need something to test my client's parser against.**

Here is a successful response to `completion/complete` under the Model Context Protocol (MCP) schema version 2026-07-28, typed as `CompleteResultResponse`:

```json
{
  "jsonrpc": "2.0",
  "id": "completion-example",
  "result": {
    "resultType": "complete",
    "completion": {
      "values": ["flask"],
      "total": 1,
      "hasMore": false
    }
  }
}
```

The server offers one value, `flask`, reports a `total` of 1 and signals with `hasMore: false` that nothing further exists. Your parser should treat `total` and `hasMore` as optional. Servers on this version must include `resultType`; if a server on an earlier version omits it, the client must treat it as `"complete"`.